`meta-ads`, a component of the Social Ads by OG plugin in the Claude marketplace, covers Meta Ads on Facebook and Instagram and is described as working "with Opus Growth". According to its listing, it handles campaigns, ad sets, ads and Instagram post ads; click-to-WhatsApp, Messenger and Instagram Direct ads; and lead forms, audiences, pixels and conversions.